**Q: Advisor or orchestrator? We want to add a second Claude model and can only build one.**

The measurements favor the orchestrator, under a condition. An orchestrator delegates subtasks to subagents, up to 25 at a time. With subagents on the next model down (Claude Opus 5.5 directing Claude Sonnet 5.5), it cost about a third less than the orchestrator's model alone at default effort, with no measurable quality loss. That figure is for work larger than one context window; for routine work, measure before adopting it.

The advisor looked weaker in Anthropic's tests. On coding it added about 1.4 extra calls per attempt for a small gain that may be chance, at about 2.1 times the cost of the model alone. On chart reading it lowered quality.